The portfolio-monitoring skill in Anthropic's anthropics/financial-services repository tells Claude to ask the user in three situations. If no budget or plan is provided, Claude should always request one to compare against. Claude should not assume sector-specific key performance indicators (KPIs) and should ask what matters for the company. If covenant levels are not known, Claude should ask for the credit agreement terms.